**What `Client::builder()` leaves out on AWS and Google platforms (Rust)**

`Client::builder()` on a cloud platform client in `anthropic::platforms`, part of the Claude API Rust SDK, performs no credential search. It does not pick up default AWS credentials, and it does not pick up default Google credentials. The constructors that do are the platform's `Client::from_env()` and `ClientBuilder::from_env()`. For Amazon Bedrock with the `bedrock` feature enabled, a builder that finds the defaults starts like this:

```rust
anthropic::platforms::bedrock_mantle::ClientBuilder::from_env().region("us-east-1").build()?
```